**Sanity connector: JSON and Markdown variants**

The Sanity connector for Claude provides its document creation and editing tools in two formats, JSON and Markdown. For creation, the Claude marketplace listing names one tool per format, and for patching (editing an existing document) it does the same:

```
create_documents_from_json
create_documents_from_markdown
patch_document_from_json
patch_document_from_markdown
```

The create tools use the plural "documents" in their names, while the patch tools use the singular "document."